**How the estate-and-tax-brief document opens**

The brief produced by estate-and-tax-brief, a skill in Anthropic's Claude for Financial Advisors plugin, starts with what was discussed and what was actioned since the household's last meeting. That history comes from the advisor's CRM, and the skill names three: Wealthbox, Redtail and Salesforce. The stated purpose of putting it first is to keep the meeting from retreading old ground that advisor and client have already covered.